**Ask an admin: our own key for Claude on Google Cloud**

*My team has used Claude Models on Google Cloud (Anthropic managed) for several months. A colleague says that we can encrypt stored data with a key of our own. How do we start, and will it cover what we've already written? — Tomasz*

Your colleague means customer-managed encryption keys, or CMEK. The idea is that you create an encryption key in a cloud key service that belongs to you, you stay in control of it, and Anthropic uses it to encrypt certain data at rest. Across Anthropic's products the possible services are AWS KMS, Google Cloud KMS, and Azure Key Vault. For Claude Models on Google Cloud (Anthropic managed), the key is a Google Cloud KMS key, so follow the Google Cloud KMS setup.

Two things come before any key work. First, CMEK is optional and has to be turned on. If your organization is eligible, your Anthropic account team is the contact for that. Second, the person who performs the setup needs the Claude Admin role, which has this identifier:

```text
roles/claude.admin
```

Search for that exact string when you check who holds the role.

As for your months of existing data, the answer is no. Protection starts when the key takes effect and applies to what is written from then on. Anything written earlier is outside your key. When you describe the change to your team, say "data written since the key took effect" and avoid saying "our data." Keep the word "certain" in mind as well, because CMEK applies to certain data at rest, and the product that you use determines which.